The value `"discovery"` appears as a `type` inside the example 200 response for `GET /v1/organizations/federation_issuers/{federation_issuer_id}`, the Claude API's beta Get Federation Issuer call. Next to it sit the fields `ca_cert_pem` and `discovery_base`. These three are not top-level properties of the federation issuer, which is a registered external OIDC identity provider whose own `type` is `"federation_issuer"`. They are grouped in the nested object named `jwks`.